**Q: I'm new to Claude plugins. I have a pile of sources and want one memo in Google Docs that shows where the claims come from. Which skill from Automations.app should I look at?**

Look at google-docs-research-synthesis. It is one of the 12 skills in Google Docs Skills - Automations.app, a plugin that Automations.app offers in the Claude marketplace. The listing says the skill synthesizes sources into a Google Docs research memo, and it names two features of that memo: evidence links and clear uncertainty. The evidence links address your wish to show where claims come from, and the memo is also meant to make clear what remains uncertain.